**Choosing where auto mode's review runs**

A solo founder, Noah, connects Claude Code directly to the Anthropic API and works in auto mode, where a classifier reviews actions. He watches his usage closely and wants to decide for himself whether that review happens on the server or locally.

The environment variable `CLAUDE_CODE_AUTO_MODE_SERVER` gives him the choice. Claude Code 2.1.281 (September 23, 2026) changed it to also apply on a direct Anthropic API connection. The value `1` opts in to the server-side auto mode classifier. The value `0` opts out, and the local classifier then counts toward usage. Noah opts in:

```
CLAUDE_CODE_AUTO_MODE_SERVER=1
```

A day later, version 2.1.282 (September 24, 2026) made the server-side classifier the default on a direct Anthropic API connection when telemetry is off, with `0` still opting out.